To make a table cell clickable in a slide generated with pptxgenjs, the URL goes inside the cell object's `options`, under `hyperlink`, next to the text styling:

```javascript
// Table cell with Capital IQ deal link
{
  text: "View →",
  options: {
    hyperlink: {
      url: `https://www.capitaliq.spglobal.com/web/client?#offering/capitalOfferingProfile?id=${transactionId}`
    },
    color: "2B5797",
    fontSize: 9,
    fontFace: "Arial"
  }
}
```

The visible label is "View →", colored `2B5797` at font size 9 in Arial, and `transactionId` identifies the funding round. This use of `options.hyperlink` is how S&P Global's funding-digest skill links each deal to Capital IQ.